A cloud administrator has inherited a Google project from a colleague who changed teams, along with a note containing only the project's number. He wants to check how its data settings are configured in the Anthropic organization and adjust them from Python.

The Anthropic Python SDK exposes these settings as data controls, in beta, under `client.beta.organization.providers.google.projects.data_controls`. The note is enough to find them, because both methods are keyed by `project_number`.

```python
controls = client.beta.organization.providers.google.projects.data_controls
current = controls.retrieve(project_number)
changed = controls.update(project_number, **params)  # params: request fields
```

`retrieve` reads the controls with GET /v1/organizations/providers/google/projects/{project_number}/data_controls. `update` changes them with a POST to the same path. Either call returns a `BetaGoogleManagedProjectDataControls` object, so `current` and `changed` have the same type.